**`refusing to apply` after a teammate tweaked our agent in the Console**

*I thought the files always win and `ant apply` would just overwrite it. What happened?*

The files win only if you say so. `ant apply`, the `ant` CLI command that syncs Claude API resources with files, stops when a resource it manages was edited, archived, or deleted somewhere else, such as the Claude Console. The printed plan closes with `This plan cannot be applied:` followed by the reason, and the command exits with `refusing to apply`.

To go ahead anyway:

```bash
ant apply --force
```

With `--force`, the command overwrites the outside edit or creates a replacement resource.